# Timeline of a Ship Your First Managed Agent session

The Ship Your First Managed Agent workshop from Anthropic builds an incident-response agent team on Claude Managed Agents in a fixed order. At every stage Claude Code writes the code, and the participant pastes one prompt and then talks to the resulting agent.

**Setup.** With Python 3.10+, Claude Code and an Anthropic API key (supplied by the organiser in a workshop), the participant clones anthropics/cwc-workshops, creates a virtual environment and runs `pip install -r requirements.txt`. They copy `.env.example` to `.env`, add `ANTHROPIC_API_KEY`, run `python data/generate_log.py` and launch `streamlit run app.py`. The dashboard opens at `localhost:8501`.

**Part 1, 10 minutes.** The prompt is "get the agent online". Eight functions get filled in, covering the environment, uploaded log, skill, agent, session, event stream loop, custom tool handlers and session delete. The result is one agent with a runbook skill and custom tools that finds the root cause of one on-call page.

**Part 2, 15 minutes.** The prompt is "give it a team of investigators". An incident commander now works with one investigator per page, in three parallel threads.

**Part 3, 12 minutes.** The prompt is "give it memory". Memory stores hold the team history and the agent's own notebook. After a run, the Memory page displays what the agent noted and a version history tying notes to the session that wrote them. In a later session the commander begins from those notes, either answering from them in under a minute or dispatching investigators to re-check them.

**Part 4.** File output is added: the agent produces a postmortem PDF, and a download button appears in the dashboard.